Some tokens on a Claude API bill come from text the developer never wrote: once `tools` is set, the API automatically inserts a system prompt that enables tools. Other tokens come from content that travels in the request or response itself. Names, descriptions and schemas sit in the `tools` parameter, `tool_result` blocks are sent in requests, and `tool_use` blocks appear in requests as well as responses. These four items account for the extra tokens of tool use.